**Q: One startup script for Linux servers and developers' Macs. Can both pass the same directory to `ant beta:worker poll`?**

Branch on the operating system. `--workdir` sets the working directory of the Claude Managed Agents worker for self-hosted sandboxes (beta), and omitting it means the current directory.

Linux should use `/workspace`, where Anthropic's cloud sandboxes keep skills and repositories:

```bash
sudo mkdir -p /workspace && sudo chown "$USER" /workspace
ant beta:worker poll --workdir /workspace
```

macOS has a read-only root volume, so `mkdir` can't create `/workspace`:

```bash
mkdir -p ~/workspace
ant beta:worker poll --workdir ~/workspace
```

On a Mac, an agent that uses skills also needs that directory's full path added to its system prompt. Running `echo ~/workspace` prints the path.